**Q: I think the Zoom Scribe job listing takes a state parameter and pages with a token. Have I got that right?**

You have. Listing batch jobs in Zoom AI Services Scribe uses `GET /aiservices/scribe/jobs` (operation ID `listBatchJobs`), and the Zoom plugin's Scribe API reference shows three query parameters for it: `state`, `page_size` and `next_page_token`. The response has two keys, `jobs` and `next_page_token`. Because `next_page_token` is both a response key and a query parameter, the token returned by one call is what you send on the following call to continue through the list.